On-demand compaction, a Claude API beta enabled by the `compact-2026-09-04` header, returns a signed summary called a `compaction` block and does not edit the stored history. Rewriting `messages` is up to the application. It deletes exactly the messages it submitted for summarizing and puts the block in first position. Threshold compaction, a separate kind of compaction, reverses both points: its block comes after the messages it summarizes, and the API drops those messages for the developer.